**An `organization_id` with no prefix**

Seeing a value such as `91012d09-e48b-438e-a489-1bebfd8fa6f9` under `organization_id` can surprise anyone used to Claude Compliance API Activity Feed, chat, or project records, where that field starts with `org_`. The bare UUID is expected in one response, and it equals the organization's `uuid` from List organizations. That response describes which data-privacy, security, and capability settings really apply to a single organization, and it comes from the effective-settings endpoint.